Unattributed usage shows up as its own row in a usage report grouped by user profile: each profile with usage gets a row, and one extra row with a `user_profile_id` of `null` covers whatever named no profile. Set that row's `requests` against the sum over every row, after fetching all pages. The check works on the Claude API and Claude Models on Google Cloud (Anthropic managed). Request about one recent day with `limit=1000`, `group_by[]=user_profile_id` and no `time_bucket_width` from the usage endpoint of the Usage and Cost Analytics API, a beta API that requires a beta header.